A hostname, a port and possibly a password describe the proxy that a Java application must use to reach the Claude API. In the Anthropic Java SDK, the first two go into a `java.net.InetSocketAddress`, which is combined with `Proxy.Type.HTTP` in a `java.net.Proxy`. That type handles HTTPS requests as well.

```java
Proxy proxy = new Proxy(Proxy.Type.HTTP, new InetSocketAddress("proxy.example.com", 8080));

AnthropicClient client = AnthropicOkHttpClient.builder()
    .fromEnv()
    .proxy(proxy)
    .build();
```

This example covers a proxy with no password. One that does need a password requires a second builder call next to `proxy()`, named `proxyAuthenticator()`.